The command-development skill in Anthropic's plugin-dev plugin lists five "User Experience" practices for interactive Claude Code slash commands, which gather input through the AskUserQuestion tool. A command should set expectations by telling the user what to expect, and it should explain its purpose. It should provide defaults by suggesting recommended options, allow escape by letting the user cancel or restart, and confirm actions by summarizing them before executing.